**Paging through beta files in C# after `HasMore` went away**

Paging code that checked `HasMore`, read `FirstID` or `LastID`, and passed `BeforeID` or `AfterID` stopped matching the beta file list in release 12.44.0 of the Anthropic C# SDK (2026-08-27). That release moved `FileListParams` to `Page` / `Ids` and gave `FileListPageResponse` the properties `Data` and `NextPage`. `HasMore` was also dropped from `SkillListPageResponse` and `VersionListPageResponse`. Callers of `Paginate()` saw no change to that method. The file listing call and its result type are:

```text
client.Beta.Files.List()  -> FileListPage
```